How much of an organization can an admin credential touch? At `platform.claude.com`, home of Claude Console organizations, the answer is all of it, whether the program holds a token with the `org:admin` scope or a Console Admin API key. At `claude.ai`, where Claude Enterprise organizations are managed, access is bounded by the scopes attached to the credential, which is an Enterprise Admin API key. The site that an organization uses for its administration therefore tells a developer which credential to obtain.